Before a matter's closure is written to disk, the user gets to see exactly what will be recorded. That preview covers the complete close entry and the changes to the YAML matter log, `_log.yaml`, where fields like `status`, `closed` and `outcome` are set. Showing both items comes first and writing comes second. Claude receives this instruction under the "Confirm" heading of `matter-close`, the skill for closing matters in the litigation-legal plugin of Anthropic's claude-for-legal repository.